`<case>.txt`, in the Anthropic SDK shared accumulator fixtures, is the raw HTTP streaming response, captured verbatim. It opens with a status line, continues with the response headers and a blank line, and ends with the `text/event-stream` body. That body is made of `event:`/`data:` frames and includes `ping` and `message_stop`. The content is what this command writes to a file:

```sh
curl -N -D - .../v1/messages
```